**I'm filing the access request for our user profiles project on the Claude API. What exactly should I ask for? I'd written down "Admin API key".**

Cross that out, because you don't need an Admin API key. User profiles identify each end customer's traffic, and the work involves two jobs, both using credentials from the organization that serves your end customers. To create and manage profiles, ask for an access token for that organization with the `workspace:developer` scope, for example from Workload Identity Federation. That credential also needs the developer role or higher. To send profile IDs on requests, any credential from the same organization that can call the Messages API works.